Two departments at a university report different figures for "active students," and the data steward is asked to settle on one definition and show where each figure came from.

The university keeps its analytics in Qlik Cloud, and the Qlik listing in the Claude Marketplace addresses both tasks. Through it, users can manage governed assets such as glossary terms, master dimensions and measures. The steward can therefore work with Claude on a glossary term for "active student" and on the measure used to count them. The listing also lets users trace lineage end-to-end, meaning the path that data follows from where it starts to where it is used, which is how the steward can follow each department's figure back. The connection runs to the university's Qlik Cloud tenant and is added from claude.com/marketplace/plugins/qlik.